**Q: I always assumed an LLM judge fails anything that doesn't closely match the reference text. Is that how the grading worked in the Claude Cookbook's RAG evaluation?**

No. In the end-to-end evaluation recorded in the Claude Cookbook guide on retrieval augmented generation (RAG), published in July 2024, the Claude 3.5 Sonnet judge graded substance and did not require matching wording. It compared each generated answer with a reference Correct Answer and passed answers that phrased things differently or added extra detail. Two conditions had to hold: the answer could not contradict the Correct Answer, and it could not leave out critical information. For example, one answer about streaming text included a code example and context that the reference lacked, and Claude 3.5 Sonnet marked it correct because the core information matched.